The `cold-call-prep` skill in Anthropic's claude-for-legal Law Student plugin says it does not replace reading the case. Its questions require text the student has absorbed, so it can't help someone who hasn't read it. The skill also does not give the case's holding without asking the student first, in keeping with what it calls the drill-me pattern: "I ask, you answer."